Whose privacy policy governs a customer's user data once it enters the company's system, the company's own or the customer's? That question is the test offered to users who are unsure whether their company is a controller or a processor. Letting a user skip the controller/processor question counts as a failure mode in the setup interview, and Claude is instructed to prevent it by the cold-start-interview skill in the privacy-legal plugin of Anthropic's claude-for-legal repository.